**Why artifact analytics are not ranked or paginated**

Eight canonical MIME type values (one of them `other`) crossed with a shared-or-private split give only a small, finite number of combinations. For that reason the Claude API's beta organization Analytics API does not rank or paginate artifact activity: it returns every bucket that is not empty. Each of those (`artifact_type`, `is_shared`) buckets for a given day is described by a `BetaAnalyticsArtifactActivity` object.